Calls to a third-party service can go through with no human review once an MCP toolset in Claude Managed Agents is switched to `auto`, the policy where the server decides whether each call runs. For that reason, the advice to use `auto` on the built-in agent toolset does not extend to `mcp_toolset`. Leave it on `always_ask`, its default, and change it only when the user asks for fewer approvals.